While reviewing a pull request to her company's Claude Code plugin marketplace, Amara notices that the catalog listing for a plugin adds two skills, although the plugin already describes itself in its own `.claude-plugin/plugin.json`. She wonders which description wins.

The `strict` field on the plugin's entry in `marketplace.json` settles it. It matters when two things are true together: the fetched plugin has its own `plugin.json`, and the entry declares at least one of six component fields, namely `commands`, `agents`, `skills`, `hooks`, `outputStyles`, or `themes`. With `strict: true`, the default, Claude Code combines them: the entry's fields are appended to `plugin.json`, except that `hooks` matchers replace the manifest's per event. With `strict: false`, the overlap is a conflict and the plugin fails to load. To accept the extra skills, Amara leaves `strict` at its default.